Sofia records screencasts of her coding and wants no pop-ups from Claude Code on camera. Her co-host uses iTerm2 and wants both a pop-up and a bell when a task completes or a permission prompt waits.

One Claude Code setting, `preferredNotifChannel`, serves both. Apart from the default `"auto"` and `"terminal_bell"`, it accepts these strings:

* `"iterm2"`: an iTerm2 desktop notification
* `"iterm2_with_bell"`: an iTerm2 desktop notification plus the bell
* `"kitty"`: a Kitty desktop notification
* `"ghostty"`: a Ghostty desktop notification
* `"notifications_disabled"`: no notification

The co-host picks `"iterm2_with_bell"`. Sofia puts this in her `~/.claude/settings.json`:

```json
{
  "preferredNotifChannel": "notifications_disabled"
}
```

Either of them can also use the **Local notifications** row in `/config`.